**Q: Our team runs on Slack, Notion and Linear. Which apps does Anthropic's productivity plugin come ready to connect to?**

All three of yours are among the included MCP connections of the productivity plugin in Anthropic's knowledge-work-plugins repository. The README lists them by category and purpose:

- Chat: Slack, for team context and message scanning.
- Email and calendar: Microsoft 365, for action item discovery.
- Knowledge base: Notion, for reference documents.
- Project tracker: Asana, Linear, Atlassian, monday.com and ClickUp, for task syncing.
- Office suite: Microsoft 365, for documents.

Microsoft 365 appears twice because it fills both the email and calendar category and the office suite category. The plugin's CONNECTORS.md file covers alternative tools in each category.